**On-demand actions (build-connector's default Zapier mode)**

On-demand actions are the default Zapier mode in the build-connector skill of Anthropic's small-business plugin. Zapier's MCP server exposes a tool's actions, and Claude calls them only when a skill runs. In this mode nothing is scheduled, nothing polls, and no Zap (a standing Zapier automation) exists in the owner's dashboard. Tasks, the units Zapier bills for, are used only on actual use. The skill says most scopes need only this, and gives two examples: a lead pull when the morning brief runs, and a record lookup when the owner asks.